**Decision guide: wire a connector now or mock it (launch-your-agent skill)**

Anthropic's launch-your-agent skill for Claude Code scopes a first version (v0) of an agent on Claude Managed Agents and plans later work as v1, v2 and onward. Its interview guide settles each outside system with the questions below.

**Which credential does the system need?** For a SaaS product behind a login with a remote MCP server (Slack, Linear, Notion, GitHub), the configuration is an `mcp_servers` entry plus an `mcp_toolset` plus a Vault credential of type `mcp_oauth` or `static_bearer`. For an API or CLI that takes an API key (the founder's backend, Stripe, Airtable), it is a Vault `environment_variable` credential with host allowlisting on the credential.

**Is the key or token available right now?** This is the skill's "credential test". If the answer is no, v0 does without it. The substitutes are public web content, pasted samples or a mocked connector. The credentialed version, using a vault, is swapped in later.

**Is the destination Slack or email?** Both take real setup: app creation, OAuth or a webhook, and a token in a vault. The default is therefore to mock in v0 and wire for real in v1. A founder who wants the connection immediately gets it, after Claude pulls the latest connector docs. For any named destination, Claude states which MCP server and vault credential apply, and whether the route can be wired today or is Next direction #1, the first planned follow-up.

**What does mocking involve?** The agent writes schema-true payloads to an outbox or calls a stubbed custom tool, using the endpoint schemas in `mock-connectors.md`. Its behaviour already fits the real system, so the real connector is a one-step swap in v1.

**Is the input sensitive?** Claude reminds the founder that the sandbox and Anthropic store session data (no ZDR, or zero data retention). Synthesized data is fine for v0.